**Q: Airwallex, unpaid invoices only. Which filters?**

The connector notes in Anthropic's small-business plugin say to pass both of these to `list_billing_invoices`:

```
status: FINALIZED
payment_status: UNPAID
```

The payment filter alone is not enough, because a `VOIDED` invoice still reports `UNPAID`. Three other details affect the results. Rows carry `billing_customer_id` instead of a customer name, so call `retrieve_billing_customer` for the name and email. The `number` field is Airwallex's own numbering; the ledger invoice number, when present, is in `metadata`. The date filters `from_created_at` and `to_created_at` take the `+0000` offset form, since a trailing `Z` is rejected on the invoice list.